A ferry operator's timetable assistant should fall back to a static schedule page whenever the Claude API answers with any 5xx status, with special wording when the status is 529. Listing the numbers one by one is unnecessary. In the Java SDK, `InternalServerException` catches every 5xx, such as 500, 504, and 529, so narrower handlers must precede it:

```java
} catch (OverloadedException e) {
    // 529
} catch (GatewayTimeoutException e) {
    // 504
} catch (InternalServerException e) {
    // every other 5xx
}
```

PHP uses the same name, `InternalServerException`, and Ruby uses `InternalServerError`. Rust matches `CallError::Api(error) if error.is_server_error()`. The narrower-first order holds in all four. A 503 with type `overloaded_error` lands in the general handler, not the 529 one.